Repeated failures of one stale thinking block inflate any per-request tally. With `drop_block` set on a Claude API model that has preserved thinking, every request replaying an invalidated block reports it again in `input_transformations`. Take ten turns and a single history edit at the third: eight responses carry entries, all stemming from that one change. Tracking only newly dropped blocks within each conversation yields the right answer, a single break, and that method is the counting rule.